A solutions architect at a logistics firm is drafting a design note. Some integrations will run as small programs started on a dispatcher's machine, others will sit behind a web address, and one unusual system fits neither description. He wants to know which ways of carrying messages he can count on.

The Model Context Protocol (MCP) specification, revision 2026-07-28, defines two standard transports, meaning bindings that frame and deliver MCP messages. The first is stdio, which sends newline-delimited messages over the standard streams of a subprocess launched by the client. The second is Streamable HTTP, in which each message is an HTTP POST to a single MCP endpoint. These match his first two groups.

For the unusual system, the same revision allows clients and servers to implement custom transports, which must preserve the JSON-RPC message format, the message patterns, and the per-request metadata model.